**Decision guide: task list and phase tools in the Zoho Projects plugin for Claude**

The Zoho Projects plugin for Claude offers 24 MCP (Model Context Protocol) tools, which are named operations that Claude can call. They cover portals, projects, task lists, tasks and phases, five kinds of objects in all. Eleven of the 24 deal with task lists and phases, and the questions below sort those eleven by what their names indicate.

**Is the work about task lists?** Six tools apply.

- For task lists at portal level, the tool is `getTaskListsByPortal`.
- When the scope is a project, `getAllProjectTaskLists` is the match.
- Details of a task list come from `getTaskListDetails`.
- Creation has two tools, `createTaskList` and `createDefaultTasklist`. The second is spelled "Tasklist" with a lowercase "l", unlike the other five.
- Changes go through `updateTaskList`.

**Is the work about phases?** Five tools apply.

- The general retrieval tool is `getPhases`.
- Phases of a project are covered by `getProjectPhases`.
- For detail on a phase, the name is `getPhaseDetail`, with no final "s".
- A new phase calls for `createPhase`.
- An existing phase is changed with `updatePhase`.

**Is it neither?** The remaining 13 tools serve the other three object kinds in the plugin: portals, projects and tasks.